A university department loads its Claude activity into a reporting database, using a Compliance API key restricted to its own organization. New kinds of events have appeared, and the importer quits early because it treats any short page as the last one.

Since December 8, 2026, keys restricted to one organization can read more of the Activity Feed. They return sign-ins, sign-outs, and changes to the parent organization's security settings. The rollout reaches parent organizations gradually, so another university may not see these events yet. Keys for the parent organization return the same activities as before.

The early exit is a paging bug. A page can contain fewer activities than `limit`, so its size does not signal the end. The importer should keep requesting pages until `has_more` is `false`.